Where does `await` go when streaming with the Claude API TypeScript SDK? It appears in the loop, written as `for await (const event of stream)`, which hands over events asynchronously so that the code can branch on `event.type`. The line that creates the stream is a plain assignment, and the method it calls is `client.messages.stream`:

```typescript
const stream = client.messages.stream({
  model: "claude-opus-5-6",
  max_tokens: 64000,
  messages: [{ role: "user", content: "Analyze this problem" }],
});

for await (const event of stream) {
  if (event.type === "content_block_start") {
    console.log(event.content_block.type);
  }
}
```